**Q: Claude 4 Invite Contest: which countries?**

Existing Claude users could enter the Claude 4 Invite Contest, a referral drawing for four months of the Max plan, only if they were located in one of these countries or regions:

- United States, excluding Florida, New York and Rhode Island
- Argentina
- Austria
- Barbados
- Bermuda
- France
- Germany
- Ireland
- Japan
- Latvia
- New Zealand
- Serbia
- South Africa
- South Korea
- Switzerland
- United Kingdom

The US exclusions meant that a user in New York, for example, could not participate even though most of the country could. Location was not the only test: participants also had to be 18 or older and on a Free, Pro or Max plan.